# Worked example: three problems in a Claude Desktop on 3P pilot

An administrator is piloting Claude Desktop on third-party (3P) against the company's LLM gateway, which requires each device to present a client certificate.

**First problem.** On the pilot laptop, **Test connection** passes, yet sessions fail with `No required SSL certificate was sent`. The same condition can also produce `Unable to connect to API (EPROTO)`. The gateway asked for a client certificate and Claude Code had none to send, which a passing test doesn't exclude. The administrator sets up a client certificate on the device.

**Second problem.** The Code tab now works, and the Claude tab still fails. The administrator had placed `CLAUDE_CODE_CLIENT_CERT` and `CLAUDE_CODE_CLIENT_KEY` in `~/.claude/settings.json`. That file isn't read by sessions in the Claude tab, so the administrator moves every `CLAUDE_CODE_CLIENT_*` variable into Claude Code managed settings.

**Third problem.** A tester reports that the model picker shows nothing. For a picker that is empty or missing models there are two things to examine: the gateway's response to `GET /v1/models` and the `inferenceModels` list in the configuration. The administrator finds that `/v1/models` returns an error. In that case, and also when the endpoint is unreachable, the picker falls back to `inferenceModels`. The pilot configuration had left that list empty, which explains the blank picker. The administrator fixes the endpoint on the gateway and adds entries to `inferenceModels`, so that the fallback has models to show.